Porting deployment code from the SDK to hand-written HTTP requests adds one responsibility. While a program manages Claude Managed Agents scheduled deployments through `client.beta.deployments.*` or `client.beta.deployment_runs.*`, the SDK attaches the beta opt-in without being asked. Once the same operations are raw HTTP calls, nothing adds it, and the feature requires it. Each such request must include the header `anthropic-beta: managed-agents-2026-04-01`.